With the tool runner, the beta Claude SDK helper that manages the tool-use loop, a request from Claude to call one of your functions leads straight to that function being executed. This is a security consideration for any tool with side effects, for example a `send_email` tool, one that modifies a database, or one that performs a financial transaction. Validate the inputs such tools receive, and gate destructive operations behind human approval. The manual loop is the recommended place for that gate, set inline before the function is called.